**Claude Code worktrees are slow in our monorepo. Can they check out just part of it?**

They can, with `worktree.sparsePaths`. Claude Code passes the directories you list through git sparse-checkout and writes only those directories, plus root-level files, to disk. In a large monorepo that is faster than a full checkout, which is what each worktree gets when the key is unset.

The setting covers worktrees made by the `--worktree` flag, the `EnterWorktree` tool, isolated subagents, and background sessions. Give it an array of directory paths relative to the repository root:

```json
{
  "worktree": {
    "sparsePaths": [".claude", "packages/my-app", "shared/utils"]
  }
}
```

Listing `.claude` keeps the repository's `.claude/settings.json` and `.claude/rules/` in each worktree.